A member looking for usage analytics in a Claude Enterprise organization won't reach them through organization settings, because the entry point is the Analytics item in the user menu. For someone whose role is "Custom," getting to that page depends on one of their custom roles granting the Analytics admin permission at the View level.